**Q: I'm reading through the re:Invent 2025 long-horizon coding agent demo and wondering why its notes insist on passing a VPC ID to CDK. What happens if you leave it out?**

CDK creates a new VPC. In the archived anthropics/riv2025-long-horizon-coding-agent-demo repository, a CDK deploy without the `vpcId` parameter makes a fresh VPC, and the project's AWS account has a VPC limit.

For that reason, the demo's CLAUDE.md says to always pass `-c vpcId=` with the existing VPC's ID. The alternative it gives is the Makefile target below, which passes the value automatically:

```bash
make deploy-infra
```

For your own account, the README has you set `VPC_ID` in `Makefile.local` before deploying.